Before tidying up a workspace, an administrator may want the ID, name and status of each key that is still active in it. The Claude Admin API supplies this, with one gap to keep in mind: organization-scoped keys never come back under a workspace filter, so the report shows only keys scoped to that workspace. In Python, the method is `client.organization.api_keys.list`, filtered by status and by the workspace's `wrkspc_...` ID.

```python
client = anthropic.Anthropic()

for key in client.organization.api_keys.list(
    limit=10,
    status="active",
    workspace_id="wrkspc_01JwQvzr7rXLA5AGx3HKfFUJ",
):
    print(key.id, key.name, key.status)
```